Labeling an upload as `application/pdf` happens while the stream is being wrapped, before the Claude Files API call itself goes out. In TypeScript, the MIME type is placed in an options object in the third argument position, with `undefined` in the second, and the wrapping step is awaited. The helper that does this is `toFile`, a named import from `@anthropic-ai/sdk`:

```typescript
import Anthropic, { toFile } from "@anthropic-ai/sdk";
import fs from "fs";

const client = new Anthropic();

const uploaded = await client.files.upload({
  file: await toFile(fs.createReadStream("report.pdf"), undefined, {
    type: "application/pdf",
  }),
});
```

`client.files` is available without a beta header from SDK 0.119.0.